`json_retries` is the counter that bounds retries in a Python manual streaming tool loop for the Claude API. Each `ValueError` from unparseable tool input JSON increments it, and the error is re-raised once the count exceeds 2. A successful turn resets it to 0, since the cap covers consecutive failures of one turn. API errors are not `ValueError` and propagate past the guard.

```python
json_retries = 0
while True:
    try:
        with client.messages.stream(model="claude-opus-5-6", max_tokens=64000,
                                    tools=tools, messages=messages) as stream:
            for event in stream:
                ...
            response = stream.get_final_message()
        json_retries = 0
    except ValueError:
        json_retries += 1
        if json_retries > 2:
            raise
        continue
    ...  # handle response
```